After a night of automated checks, Priya, a QA engineer, finds dozens of remote desktop connections still open. Her script lets Claude operate a test machine, and she assumed the loop tidied up when it finished.

In the Anthropic Python SDK, the beta tool runner (the loop that executes the model's tool calls) never closes a computer toolset's desktop. Closing it is her job. She passes her driver, a subclass of `BetaAbstractComputerToolset20260801`, in `tools` and wraps the run in a `with` block. Here `backend` is her connection to the machine and `confirm` is her function that approves each call.

```py
from anthropic import Anthropic
from my_desktop import MyDesktop, confirm

with MyDesktop(backend, confirm=confirm) as desktop:
    runner = Anthropic().beta.messages.tool_runner(
        model="claude-sonnet-5-6",
        max_tokens=1024,
        tools=[desktop],
        messages=[{"role": "user", "content": "Open the calculator and compute 17 * 23."}],
    )
    for message in runner:
        print(message)
```